**Release channels for Claude Code plugins**

Release channels give users of a Claude Code plugin a choice between stable and early-access tracks. The maintainer hosts two marketplaces whose entries point at different refs of the same plugin, and each user adds the one they want. Each `marketplace.json` needs its own `name`, such as `stable-tools` and `latest-tools`. Claude Code identifies a marketplace by `name`, so one user can't have two marketplaces with the same name registered at once.